A product designer at a fitness studio has mocked up a branded meeting screen for the studio's Mac app, with custom buttons and layout. The engineer building it has not yet managed to get into a Zoom meeting from the app, and the two disagree about what to build first.

The Zoom plugin's Meeting SDK macOS runbook, part of a partner-built Claude plugin in `anthropics/knowledge-work-plugins`, gives an order: "Choose default/full UI first, then move to custom UI after stable join/start." The default, or full, UI comes first; the custom UI, like the designer's branded screen, waits.

Under this advice the engineer gets joining and starting meetings working reliably with the default interface. Once join/start is stable, the team replaces it with the custom design.